After a long run, a topologist named Greta opens the output folder and wants to know which file is the answer and whether Claude may have paraphrased her carefully worded statement.

A `/math-proof:solo` run, from the math-proof plugin for Claude Code, keeps three files in its run directory, written DIR:

```
DIR/problem.md   the problem
DIR/notes.md     Claude's notes
DIR/proof.md     the deliverable
```

Greta should read `proof.md` for the result. As for her wording, the skill makes `problem.md` the authoritative text of the problem and rules out paraphrase. A problem given as a file is copied there byte for byte with `cp`. A problem given as text in the command is written exactly, with nothing added, removed or reworded. Claude is then told to read `problem.md` in full and work from it.